**Can I rescue an open session by updating its agent?**

*A Claude Managed Agents session that we've kept open for weeks runs on a model that has now been retired. If I update the agent to a current model, will that session start working again?*

It won't. An existing session can't change its model, so updating the agent doesn't repair a session that is already open. After the retirement, each new turn in that session fails with a `session.error` event whose type is `model_request_failed_error`.

In Claude Managed Agents (beta), the way forward is a new session. Update the agent to a supported model, then create a session with the updated agent, using `client.beta.sessions.create()` in Python. For other long-lived sessions, plan that switch ahead of the retirement date on the Model deprecations page.